**Q: I set the 1M context preference in our Claude Desktop config back in September, and it only seemed to affect the first model. Has that behavior changed?**

It has. Releases before Claude Desktop v2.31226.0 only moved the starting selection of the first model, which matches what you saw. On 2026-10-08, v2.31226.0 changed how the two managed settings for this preference work: `inferenceModels[].prefer1m`, set on an entry of the model list, and `modelPrefer1mContext`.

After that change, the model picker showed one entry for each model that both offers 1M and has the preference, and new sessions on that model started at 1M, whichever entry the user had picked. A device that has not reached v2.31226.0 keeps the older behavior.